The Messages API plays a limited part in async tools, the stable feature (select models, Claude Mythos 5 included) for answering a slow Claude tool call now and sending its outcome later. It keeps no connection open during a wait. It measures no timeout. It gives no report of which calls are running. The conversation is the only place from which the API reads a call's state, so tracking running calls and waiting on them fall to your application.